**Fast mode removal for Claude Opus 4.7**

Fast mode, requested with `speed: "fast"`, was removed for Claude Opus 4.7 on July 24, 2026. Requests to `claude-opus-4-7` carrying that setting return an error. They do not fall back to standard speed, unlike the same kind of request to Claude Opus 4.6. Claude Opus 4.7 itself remained available at standard speed. To continue with fast mode, migrate to Claude Opus 5 or Claude Opus 4.8.